**Annotated listing: a hotel-booking helper on the Python tool runner**

This program uses the tool runner, a beta helper in Anthropic's Python SDK that executes tools for Claude and manages the exchange with the Claude API.

```python
import json
from anthropic import Anthropic, beta_tool

client = Anthropic()


@beta_tool
def get_room_rate(room_type: str, currency: str = "EUR") -> str:
    """Look up the nightly rate for a room.

    Args:
        room_type: Room category, e.g. double
        currency: Currency code for the price
    """
    return json.dumps({"rate": 120, "currency": currency})


@beta_tool
def count_nights(first_day: int, last_day: int) -> str:
    """Count the nights between two days of one month.

    Args:
        first_day: Day of arrival
        last_day: Day of departure
    """
    return str(last_day - first_day)


runner = client.beta.messages.tool_runner(
    model="claude-opus-5-6",
    max_tokens=1024,
    tools=[get_room_rate, count_nights],
    messages=[
        {
            "role": "user",
            "content": "What is a double per night? How many nights from the 3rd to the 8th?",
        }
    ],
)
for message in runner:
    print(message)
```

**The decorators.** No JSON schema appears in the file. `@beta_tool` builds one by inspecting each function's arguments and docstring, which is why both functions carry type hints, a one-line summary and an `Args:` block.

**The return lines.** Neither tool hands back a dictionary or an integer. Structured data must be encoded as a string, so the rate passes through `json.dumps` and the night count through `str`. Each string becomes a single text content block.

**The runner call.** The method lives under `client.beta.messages` and is spelled `tool_runner` in Python. It receives `model`, `max_tokens`, `tools` and `messages`, and the decorated functions go straight into `tools`.

**The tool list.** One runner holds both tools. The question has two parts, and the runner executes whichever function Claude calls.

**The loop.** Iterating over `runner` yields messages, and this program prints each one.